Before an annual review, Tom, a retirement-focused planner, usually rereads last meeting's notes, skims recent emails, opens the financial plan and looks for research on whatever the client raised. He would like one step to collect all four.

The `pre-meeting` skill in Anthropic's Claude for Financial Advisors plugin gathers each of these for a review prep document. Meeting notes come from Zocks, the meeting-intelligence tool, or from the CRM. Recent correspondence comes from Gmail or Outlook. The household's plan snapshot comes from the planning platform, MoneyGuide. The meeting's topics are researched in a connected research platform, with Capital Group given as an example.

Tom supplies the household name or email and says the review is annual. The skill has Claude pull from the connected systems and fold this material, along with CRM, portfolio, custodial and estate data, into the agenda, talking points and action items.